**Q: Did Anthropic's automatic migration off the global routing opt-out make our Claude bill go up?**

That depends on which models you call. Legacy models are unaffected: the move from the organization-level US-only opt-out to the new geo controls has no pricing impact on them, and they remain on standard pricing.

Newer models follow the current data residency pricing. For Claude 4.6 and later, US-only inference costs 1.1x the standard rate across input tokens, output tokens, cache writes and cache reads. A migrated workspace has `allowed_inference_geos: ["us"]` and `default_inference_geo: "us"`, so its requests run US-only. Account for the multiplier when you upgrade from a legacy model to, say, Claude Opus 4.8.